**What a user sees when an SSH host fails Claude Desktop's policy check**

A Code session over SSH keeps running when Claude Code on the host doesn't confirm the organization's permission rules to Claude Desktop (3.6556.1 or later). The user gets a notice that advises having the host's Claude Code managed settings checked, unless the sandbox's `overridden` message is already on display. Missing limits are listed in the notice when Claude Code discloses the settings it applies. Devices that rely on the local configuration file can show a variant that opens with `The policy set in Setup`. The standard wording opens with "Your organization's policy isn't fully applied on `<host>`."